**Q: My web agent needs to attach a PDF to a form and notice when a download happens. Does `browser_toolset_20260801` do that by default?**

Partly. When Claude's browser use tool launched on August 19, 2026, download reporting was among its capabilities, and so was file upload, but upload was opt-in, so your integration has to turn it on. The launch built five additions on top of screenshot-and-click control:

- element references
- form input
- tab management
- download reporting
- file upload (opt-in)

The tool was a client toolset that drove a browser hosted by your own application. On the Claude API it supported Claude Fable 5, Claude Mythos 5, Claude Opus 5, Claude Sonnet 5, and Claude Opus 4.8.